The `mcp-tunnel` Secret in the `mcp-tunnel` namespace is, by default, where a Helm install of an old beta MCP tunnel in Claude Enterprise keeps the credentials to delete in the final replacement step. For Docker Compose, the thing to delete is the old install's `data/` directory, addressed by its full path. Do this after archiving the old tunnel, for each of its installs, with commands that don't name `mcp-tunnel-3`, the new install.